To see the email Claude drafted, the script it handed to a tool, or the words it used in a web search, an administrator of Claude for M365 looks at the tool span sent to a custom OpenTelemetry collector. What Claude passed to the tool is stored there in the `tool.input` attribute. Two limits apply: content is kept only as far as the attribute size cap, and some kinds of tool call have no span at all.